**Does a Claude design system apply to slide decks too, or only UI mockups?**

It covers three kinds of work: decks, designs and prototypes. A design system is the record of your brand that Claude builds from, and its colors, type styles and fonts carry into all three. Components have a narrower reach. Designs and prototypes can also use your team's real components, provided the design system includes them. So a deck picks up your palette and typography, while a prototype can pick up those and your actual components too. Design systems are a beta feature on Pro, Max, Ultra, Team and Enterprise plans, and Free accounts don't have them.